Leaving **Check prompts and tool calls** at its default of on isn't enough for a Claude Enterprise organization to have Claude's tool calls inspected before they run. The organization must also have **Validate tool calls** on. With both settings active, its AI security server is asked about a response that contains tool calls while none of them has yet run, and a single allow or deny covers the whole group. Inference hooks name this event `tool_call`.